**If I swap the tool list for today's Claude Managed Agents session, will tomorrow's sessions inherit the change? That worries me a bit.**

They won't, provided you make the swap with a session override. In the Managed Agents beta (`managed-agents-2026-04-01`), `model`, `system` and `tools` are defined on the agent through `POST /v1/agents`. A session's `agent` field also has a form called `agent_with_overrides`, which overrides those agent settings for that session only. Today's run gets the different tools, and the override does not extend to any other session.

The same mechanism covers a one-off model or a one-off system prompt. It doesn't replace agent creation, though: a session always needs an agent that already exists, so the agent has to be created first, override or not.